**Matching the work to what comes back in Slack**

A quick question comes back as an ordinary Slack message holding the answer, list, or summary. Data, images, and generated documents arrive as attachments, shared like any other file. Digests, indexes, and standing reports take the shape of a message or file that gets edited in place as time passes. Dashboards, prototypes, and reports can become a web page published on claude.ai. These are the four result forms of Claude Tag, Anthropic's Claude-in-Slack product: a reply, a file or chart, a page kept current, and a hosted page. All of them land in the thread where the request was made.